A freelance grant writer, Oluwaseun, keeps one application scattered across his work apps, a Claude project, a few Claude chats and the funder's website. His workaround is a sticky note listing every place to check, and it stops working the moment he leaves his desk.

Claude Duet, a proactive agent, suits goals whose work is spread out like this. It can notice a change in one place and take the next step in another, across connected apps, Claude chats and projects, or websites and services in a browser. Oluwaseun can follow that work from one thread, even after he leaves his desk. To set it up, he connects the apps he works in and reviews which projects and sessions Claude Duet can access.